Delivery order for Claude Managed Agents (beta) webhooks carries no guarantee, so the sequence in which events reach your server may differ from the sequence in which they occurred. A resource's `.deleted` event can land ahead of its `.archived` event. A `session.status_idled` event can land ahead of `session.outcome_evaluation_ended` even when the outcome was produced first. Set your application's state from the resource you fetch through the API, and don't infer it from which event came last.